The administrator of a shared sales workspace is tired of finding lists with almost the same name that nobody remembers making. Before reps start asking Claude to save results, he wants to know whether it will create lists unprompted.

Under the roi-attribution skill in Common Room's partner-built plugin, Claude is told to ask the user before creating a segment, the named group of organizations that holds attributed accounts. It shows the segment's name and its count, so the user sees what would be created and how large it is. Claude also checks for an existing segment of that name with `commonroom_list_objects`.

The same skill notes that near-duplicate segment names are common. The creation itself uses `commonroom_create_segment` with entityType `organization` and no filter, and the name reflects the attribution's definition, slice and window.